Matching a chatbot question against stored articles in `hacker_noon_tech_news` depends on a vector search index in the Claude and MongoDB RAG tutorial from the Claude Cookbook (March 2024). The definition declares one field of type `vector` at path `embedding`, with `numDimensions` set to 1536 and `similarity` set to `cosine`. Enter it in the JSON editor on MongoDB Atlas and name the index `vector_index`.

```json
{"fields": [{"numDimensions": 1536, "path": "embedding", "similarity": "cosine", "type": "vector"}]}
```